On Friday, a crossword-puzzle site's developer sent a link to a dozen friends, inviting them to try logging in with their Claude accounts. She had registered the site's OAuth app that week and could log in herself as a test user. None of the friends could.

The new app is behaving as designed. With signing in with Claude, a Beta Service on Claude Platform, every new OAuth app starts in testing. In that state, the app's test users are the only people who can sign in, and her friends aren't among them.

Opening the crossword site to other Claude users takes two steps. She publishes the app, and Anthropic reviews it. Until both have happened, the login works for test users alone.